**My 1-day Claude API key ran out with no email at all. Doesn't Anthropic always warn you?**

Not for keys that short. Anthropic sends an email before a Developer API key expires only if the key lasts at least 3 days. The 3-hour and 1-day presets fall below that threshold, while the 7-day and 30-day presets are above it.

Note who gets the message, too: it goes to the key's creator. If a teammate created the key that you use, the warning is addressed to them. For a short-lived key, check its expiration yourself in the API keys table of the Claude Console.